SEP-2567, the Model Context Protocol (MCP) proposal created on 2026-03-11 to remove sessions, takes the position that explicit identifiers can serve application state. In its view the session abstraction adds constraints and offers no corresponding benefit. It names three of them: fixed cardinality, undefined lifetime, and list endpoints (such as `tools/list`) that cannot be cached across session boundaries.